During a migration, Olu gave a data pipeline's service account admin rights in a workspace. The migration is finished and he wants to step it down to developer, but he wonders whether the old role has to be revoked in a separate call.

With the Claude API's Update Service Account Workspace Member endpoint, one request is enough. The body parameter `workspace_role`, of type `NoBillingWorkspaceRole`, is the new role for the service account in that workspace, and it replaces the current role. Olu posts this body to `/v1/organizations/workspaces/{workspace_id}/service_accounts/{service_account_id}`:

```json
{
  "workspace_role": "workspace_developer"
}
```

After the call succeeds, the account's role in that workspace is `workspace_developer` instead of `workspace_admin`. The request needs an OAuth access token with the `org:admin` scope and applies only to an explicit membership.